**I'm writing one helper, "attach spending cap", for both sessions and deployments in Claude Managed Agents. Same rules for each, I take it?**

The rules differ, so the helper needs two branches. In the Managed Agents beta, `budget` is a hard dollar cap on list-priced spend, and what separates the two resources is when it may be added.

A session accepts `budget` only at creation. A session update can change or remove an existing budget, but it can never add one. That also means a removed session budget cannot be put back.

A deployment, which fires sessions on a schedule, is more flexible: its `budget` can be added where none exists and re-added after it has been cleared. The deployment's budget is copied onto each session it fires.